# Test plan: an order-lookup assistant on Claude Haiku 5.5 with thinking off

**Scope.** The assistant calls the Messages API through the Python SDK with `thinking={"type": "disabled"}` at `high` effort or lower, so Claude Haiku 5.5 answers without reasoning first. It uses tools in a tool loop, the cycle of tool calls and tool results inside one turn.

**Test 1: the model accepts the value.** A `thinking.type` value that the Models API reports with `supported` as `false` returns a 400 error, so the suite reads the capability before any request is sent.

```python
client = anthropic.Anthropic()

model = client.models.retrieve("claude-haiku-5-5")

assert model.capabilities
types = model.capabilities.thinking.types
assert types.disabled.supported
print("between_tools:", types.between_tools.supported)
```

**Test 2: needed tools get called.** Send questions that can't be answered without a lookup, such as the status of an order. With thinking off, Claude Haiku 5.5 can skip a tool call that it needs. The test fails when an answer arrives with no call.

**Test 3: calls are real calls.** Thinking off has a second failure mode, in which the model writes the tool call out as plain text. The test scans text blocks for tool names and arguments and fails when it finds them in place of a call.

**Test 4: the setting holds during a loop.** Record `thinking.type` on every request in a tool loop and require one value throughout. The setting may change between turns only.

**Test 5: no conflicting features.** Inspect outgoing requests for thinking block clearing and for the `block_binding` field of preserved thinking. Either one returns a 400 error when thinking is off.